**Why product copy calls for a runtime plan**

Which marketing angle works best changes from product to product, and the most useful variations hinge on specific features and on the intended audience. A fixed template would produce the same styles every time. Letting one LLM read the request and decide on the angles, then handing each angle to a worker LLM to write, lets the strategy follow the input. For these reasons the Claude Cookbook chose multi-style marketing copy to demonstrate its orchestrator-workers pattern.